**Rejecting oversized input before the real call**

*Our .NET service lets users paste text of any length. I'd like to enforce my own size limit before asking Claude for a reply. Can the Anthropic C# SDK measure a request up front?*

Yes. Call `client.Messages.CountTokens` with a `MessageCountTokensParams` that names the model and holds the messages you plan to send. It returns a `MessageTokensCount`, and `InputTokens` on that object is the size of the input in tokens.

```csharp
MessageTokensCount result = await client.Messages.CountTokens(new MessageCountTokensParams {
    Model = "claude-opus-5-6",
    Messages = [new UserMessageParam { Content = "Hello" }],
});
long tokens = result.InputTokens;
```

Swap `"Hello"` for the pasted text, compare `tokens` against your limit, and call `client.Messages.Create` only when the input fits.